Trail notes typed on a phone tend to be a mess, so Bruno's hiking journal for iPhone offers a button that has Claude rewrite them as a readable entry. He would like the app to contact Claude directly from the phone, and he also wants to count tokens before sending a long entry.

App Attest is the Claude API authentication method for an iOS or macOS app, and it lets the app call Claude straight from the device. Bruno registers his app, and the app gets a short-lived access token for one workspace in his Claude Console organization. He has no key to create, copy, or rotate.

Its reach is Messages and token counting in that one workspace. Both features in Bruno's plan fall within it: rewriting a note is a Messages request, and measuring an entry is token counting.